**"This session needs your organization's launcher." Why, and how do I get the SSH session going again?**

Claude Desktop is telling you how that SSH remote session began: a launcher started it, or a launcher started the session that it was made from. The launcher is what your organization names on the host to start Claude Code.

Continuing that particular session takes two things, and both must be true. The host has to still name the launcher, and the `claudeCodeProcessWrapperEnabled` setting has to be on. Have your administrator check each of them.

You only see this card when a new session can use an AWS or Google sign-in on the host, so **New session** is another way forward.